Large data processing is one of the main uses of programmatic tool calling, the Claude API feature in which Claude's code calls your tools from a code execution container. Each tool result is handed to the running code and is not loaded into Claude's context window, the text the model reasons over. The code can therefore filter or aggregate a big result first, and only the final output of the execution reaches Claude.